**`gcpAuthRefresh` and its credential check**

`gcpAuthRefresh`, the Claude Code setting that names a command for refreshing GCP credentials on Google Cloud's Agent Platform (formerly Vertex AI), is preceded by a check. Claude Code first requests an access token with the current credentials to confirm that they're actually expired. If they still work, the command is skipped. A check that doesn't finish within five seconds also causes a skip, and Claude Code then runs the command only after a request fails with a credential error.